# Self-test: interpreting Security posture data

Each scenario involves a response from the Compliance API endpoint `GET /v1/compliance/organizations/{organization_id}/security_posture`.

**1. Both your passed count and your total are below the Security posture page's. Is the arithmetic wrong?**
Not necessarily. The page counts some controls that the response omits, which can lower both numbers.

**2. One control is `failed` in the response and Passed on the page. What could explain it?**
It may be an automatic control whose check fails while a Completed attestation is in effect. Timing is another candidate: the request and the page load each evaluate the controls separately, so a setting might have changed in between.

**3. Can you list the omitted controls?**
Only partly. The response does not name them. An `id` that appeared in an earlier response for the organization and is missing now can be spotted, but one that never appeared cannot. None of them may be counted as Passed.

**4. `attested_by` has a `user_id` starting with `user_`. How do you reach the person?**
The object carries no name or email address. List organization users supplies both for current members. The same ID appears as the `actor`'s `user_id` on the attestation activity.

**5. `comments_status` is `not_permitted`. What else is affected?**
Every `attested_by` is `null` along with every `comment`, because the key lacks both `read:compliance_user_data` and `read:org_audit`.

**6. Under which `comments_status` can `null` mean no comment exists?**
Only `available`, and even then the comment may have been saved moments ago. With `not_enabled` the endpoint returns no comments for the organization. With `requires_organization_key` the key was created outside the organization, and retries are futile. With `unavailable`, or any unknown value, a later request might succeed, but some causes last until the customer acts. The endpoint itself reports `not_enabled` or `not_permitted`.